**Resent create succeeded. Do I now have two plugins?**

My first Create a plugin request to the Claude Platform Plugins API lost its response. I sent it again and it went through. I figure there's now a duplicate from the first try that I need to hunt down?

**Answer:** Almost certainly not. A marketplace normally holds only one plugin with a given name, so when the resent create succeeds, the first attempt almost certainly stored nothing. Go on with the plugin in the new response.

Had the first request stored the plugin, the resend would normally have returned `409 plugin_name_taken`. The duplicate risk you have in mind belongs to Create a version, where a repeated upload can leave two identical versions on one plugin.